Lifesight, a listing in the Claude marketplace on claude.com, describes itself as an agentic marketing measurement platform. By its own account it combines two methods, Marketing Mix Modeling (abbreviated MMM) and Causal Attribution. Lifesight says the combination serves three purposes: measuring incremental marketing ROI (return on investment), forecasting outcomes and optimizing budgets. The listing adds that the aim is to help teams make confident budget decisions.